Retyping is the part of her job that Fatima, a school district buyer, likes least. Each new supplier's contact name, service category and yearly amount are in a document on her computer, and she keys them by hand into a web form.

Cowork, a workspace in Claude, can take that over with the Claude in Chrome connector turned on. Claude opens the procurement portal in a new browser tab and fills out the intake form directly, reading the vendor details from the files in the folder Fatima chose. She logs into the portal first, since Claude works within her authenticated session. In Claude Academy's vendor onboarding example, Claude reports: "I've completed the vendor intake form in your Chrome tab. The form is ready for you to review and submit." In that example, the final check and the submission are left to the user.